A maintenance manager sees that her worst-performing lathe failed again and that nobody has diagnosed it since. She wants the morning report to tell her what to do without implying that the machine has been checked.

The machine decision on the short Operations page handles this. The page comes from the morning-plant-pulse skill in the Claude for Manufacturing plugin, and the machine decision concerns the worst asset by downtime month to date. It is four sentences at most:

- "Safety status: not assessed", whenever there is no diagnosis since the last failure
- the actions
- one evidence line
- "Precaution, not a finding: …", only when there is lockout advice

Because her lathe has no diagnosis since its last failure, the decision carries "Safety status: not assessed". The safety label and the four-sentence cap are both checked before the page is written.